**One file parse for many fields**

A script that needs several values from a Claude Code plugin's settings file should not run the frontmatter extraction again for each one. It can run `FRONTMATTER=$(sed -n '/^---$/,/^---$/{ /^---$/d; p; }' "$FILE")` a single time, which captures the YAML between the `---` markers. Each later lookup then works on that variable, for example `echo "$FRONTMATTER" | grep '^field1:' | sed 's/field1: *//'`. The plugin-settings parsing guide of the plugin-dev toolkit presents this performance optimization as "Cache Parsed Values".